A team lead is about to sign a generous limit on a research agent's network access. He reasons that the agent starts with little and gains more only on request, so the outer limit hardly matters.

The README of the `openshell-policy` quickstart (anthropics/claude-quickstarts), for Claude Managed Agents in NVIDIA OpenShell sandboxes, warns against this reasoning. The signed ceiling is the security boundary in both the Discover (staging) and Run (production) phases. Growing, promoting and shrinking, the steps that add and remove grants based on need and use, keep an agent's standing access close to what it uses, which limits what an accident can touch. They are no defence against an agent that has been turned against its operator: it can ask for anything inside the ceiling and be given it. The README advises signing only a ceiling you would accept an agent holding all of, and reading the threat model in `ARCHITECTURE.md` first.